A family-history app helps hobbyists interpret old parish records by chatting with `claude-opus-5-6`. Partway through a chat, the app sometimes injects a new standing rule, such as spelling out abbreviations. A developer is now moving that chat code over to the beta path of the Anthropic C# SDK and needs to know which type carries the rule there.

The existing, non-beta code adds a mid-conversation system message like this:

```csharp
messages.Add(new UserMessageParam { Content = "Here is the next baptism entry." });
messages.Add(new SystemMessageParam { Content = "From now on, expand all abbreviations." });
```

A mid-conversation system message is an entry in `Messages` placed right after a user message, either last or followed by an assistant turn, with the top-level `System` left as it was. On the beta path, the type for that entry is `BetaSystemMessageParam`. `SystemMessageParam` is the name used outside beta.